**One team here runs EFS through Google-managed Claude on Google Cloud, and another wants HIPAA readiness. Can those two plans collide?**

They can, so ask your Anthropic account team before anyone turns on HIPAA readiness. The link between the plans is the Business Associate Agreement (BAA). HIPAA readiness needs a BAA with Anthropic, and with a BAA, Enterprise Frontier Safeguards (EFS, in beta) is not currently available on Claude Models on Google Cloud (Google managed).

Amazon Bedrock has the same limit. A customer who already uses EFS on either of these two platforms should have that conversation with the account team first, since the agreement that the second team needs affects the availability of EFS for the first.